Yusuf's runner images contain no git credentials, so the script that pushes leftover work at the end of a session has nothing to authenticate with. He wants to trade the session's identity for a short-lived push credential from his own token service.

In a Claude Code self-hosted environment (public beta on Team and Enterprise plans), that script is the `post-session` lifecycle hook, which runs after the Claude Code child exits and before the workspace is torn down. The runner passes it the session access token in `CLAUDE_CODE_SESSION_ACCESS_TOKEN`, meant for session-scoped API calls, and Yusuf can verify and exchange it before pushing.

His network design matters. Behind a self-hosted Agent Proxy, the runner must register directly for the hook to verify the token, exchange it, or send it to the Anthropic API directly. He should also treat any credential the hook gives git as one a session can obtain.